**Waiting on approval before trying the 5.2 models**

*My manager says both new 5.2 models are gated and we have to apply before testing anything. Is that right?*

Your manager is half right. On the Claude API, Claude Fable 5.2 requires no access approval, so testing it doesn't depend on an application. The gate applies to Claude Mythos 5.2, which Anthropic offers only to organizations verified through one of its verification programs, the Cyber Verification Program being one example. If you want Claude Mythos 5.2, there are two routes: apply to the verification program that covers your use case, or get in touch with your Anthropic account team. The two models have the same capabilities.